# Comparing the Three Methods of `/law-student:session`

The `session` skill in the law-student plugin of Anthropic's claude-for-legal repository is invoked as `/law-student:session` with the arguments `<subject> <n> [--mbe | --essay | --flashcards]`. The subject and the number of questions (N) are both needed, and Claude is told to ask for them if either is missing. The optional flag picks the method, and each method hands the work to another skill in the plugin.

| Flag | Skill loaded | What runs | Extra handling |
|---|---|---|---|
| `--mbe` | `bar-prep-questions` | N MBE-style questions | Applies that skill's "Jurisdiction handling" section and labels each question `[UBE/majority]` or `[state-specific]` |
| `--essay` | `bar-prep-questions` | N essay prompts | Grades by the essay-mode rubric |
| `--flashcards` | `flashcards` | N cards | Runs the cards in `--drill` mode |

Two of the methods share a skill. Both `--mbe` and `--essay` rely on `bar-prep-questions`, and only `--flashcards` draws on the `flashcards` skill. The `--mbe` method is the default for bar prep subjects, so a student working on such a subject adds a flag to get something else:

```
/law-student:session Contracts 5 --essay
```

That command produces five essay prompts on Contracts, graded against the essay-mode rubric.

Pacing is the same whichever flag is chosen. The skill instructs Claude to present the N questions one at a time. After each, Claude is to explain why the answer is right or wrong, and to flag which body of rules applies when jurisdictions diverge.